Is it safe to delete stored preview text as soon as the finished message shows up? On a given Claude Managed Agents (beta) stream connection it is, because nothing more is delivered for an `id` after its buffered event. The beginning of a preview is just as predictable, as the same connection never announces one event twice. That announcement, limited to at most one per `event_id`, is the `event_start` event of the event deltas feature.